**Search without fetch on `vertex`**

An agent on a self-hosted Claude Managed Agents server whose inference provider is `vertex` can search the web but cannot fetch pages with the built-in tool, even with web tools turned on. Searching and fetching both work on `anthropic` (the Claude API), on `foundry`, and on a `gateway` (your own model gateway) whose format is `anthropic-messages`. In tool names, `vertex` supports `web_search` alone, and those other three support `web_search` together with `web_fetch`.